**Q: In Anthropic's initiating-coverage skill, how much space does the final report give to growth drivers?**

Growth Drivers gets 800-1,200 words. The initiating-coverage skill belongs to the equity-research vertical plugin in Anthropic's anthropics/financial-services GitHub repository, and its Task 5 (Report Assembly) reference places Growth Drivers within the report's Financial Analysis pages, which run from 18 to 30. Claude is told to cover 3-5 key growth drivers. Each one is quantified with a specific opportunity size, given a timeline and milestones, and backed with supporting data from the financial model.